To add a three-tier pricing page to a Flint-managed website, an authenticated user can type the following, which invokes a skill by name:

```
/flint:edit-site Add a pricing page with three tiers to my site
```

Naming the skill is optional, since requests may also be made conversationally, as in "Publish my site". Both are example requests from the Claude plugin marketplace listing for the Flint plugin, whose skill is `/flint:edit-site`.